**A large Grid with workspaces missing after the owner connects it**

Picture a company whose Slack Enterprise Grid holds 350 workspaces. After its organization owner connects the Grid, no more than 200 of them receive Claude Tag settings records from that step, and those arrive shortly afterward. An individually connected workspace gets its record on connection. The Claude Tag API, in beta for Claude Enterprise organizations only, calls this workspace setup, and it lists a workspace only once setup has happened.